**We have specialists who know our field much better than our developers do. Is there some way for them to judge Claude's answers in the Anthropic Console?**

There is. The Anthropic Console lets subject matter experts grade response quality on a 5-point scale. Those grades let developers see whether the changes they made to a prompt have improved the quality of the responses. Anthropic described this option in its July 9, 2024 announcement on prompt evaluation, and said that expert grading and side-by-side output comparison both enable a faster and more accessible way to improve model performance.